Getting output in a particular JSON structure from a batched Claude API request is one reason to define a tool. Running client-side functions as part of a workflow is another. Both needs are met by the same feature of the beta Message Batches API, which processes multiple Messages requests at once: the `tools` array in an individual request's `params`, where every client tool carries a JSON schema for its input.